A telecom reseller's plan-change assistant runs on Claude Opus 5. Its answers are good, the invoice is high, and the developer would rather not migrate to another model yet.

Effort, the Claude Platform setting that trades cost for intelligence on a given model, is the lever to try first when quality is fine. In Anthropic's tau2-bench retail measurement with prompt caching on, moving Claude Opus 5 from default effort to `low` took cost per task from $0.142 USD to $0.119 USD, 17% less. The pass rate was 77.8% on a three-run confirmation, against 76.0% at the start. The usage data explained the saving, as the status line from the Claude API skill's `hillclimb` search noted:

```
mechanism confirmed (output tokens -34% with calls flat)
```

The developer can run his tests at `low` and check output tokens and call counts the same way.